**The introductory-line pattern**

The introductory-line pattern addresses one situation with Claude Opus 5.6 on the Claude API: a system message comes after tool results in the conversation, and the model ignores it. The pattern is to begin that system message with an introductory line ahead of the instruction itself. It is a response to an observed problem, so it applies when an application has seen such a message being ignored.